A model running commands under Anthropic Sandbox Runtime (srt) sees only a generic reason in the `<sandbox_violations>` line when a `deniedDomains` entry blocks a connection, unless a specific one has been configured. A custom message should say what is blocked and what to use instead, for example "SSH pushes to GitHub are blocked; use an https:// remote" for the entry `github.com:22`. The key has to equal the `deniedDomains` string exactly. These messages live in the optional map `network.deniedDomainReasons`.